**Why did Claude Code kill my noisy background command?**

*I had Claude Code run a very chatty process in the background, and at some point it was just terminated. It was producing a huge amount of output. Is there some cap?*

There is a cap on output. Starting with Claude Code 2.1.77, released March 17, 2026, background bash tasks are killed if their output exceeds 5GB. The change was made to prevent runaway processes from filling the disk. If your command printed more than 5GB, that limit explains the termination, and the remedy is to make the process print less so it stays under the threshold. You can confirm that your version includes this behavior with `claude --version`.